Working alone on a birdsong identification service, a hobbyist-turned-founder signed up for the Claude Console as an individual. Her servers now have fixed addresses, and she wants her deployment script to keep a list of the addresses permitted to call Claude up to date.

That job belongs to the IP allowlist endpoints of the Claude Admin API, which are in beta. They manage an organization's list, and they need a credential for that organization. Anyone with an individual account in the Claude Console must first set up an organization.

After that step, she gets an Admin API credential. Reading the list works with an `org:admin` access token, a Console Admin API key, or a personal or service account key that isn't scoped to a workspace and whose linked account has the admin role. To replace the list, her script uses an access token.